Talking with Claude by voice while working in a coding tool is now an option for users on Pro, Max, Ultra, and Team plans. Anthropic released it as a beta rather than a generally available feature. The voice conversation takes place in Claude Code, in its web and desktop versions.